**Q: I tightened a helper agent in Claude Managed Agents. Will the agents that delegate to it start using the new version on their own?**

They won't. Updating an agent in Claude Managed Agents (beta) leaves existing version pins where they are. An agent that names your helper in the `predefined_agents` list of its `subagents`, or of its `workflows`, keeps the version it pinned. Update each of those agents too. The list is `predefinedAgents` in the Java and PHP SDKs and `PredefinedAgents` in C# and Go, where the parents are `Subagents` and `Workflows`.

Deployments have the same issue, because a deployment pins an agent version. Point every deployment that uses the updated agent at the new version.